An operations assistant at a pet-supply store is preparing a month of posts and asks how fast designs can be produced, and whether checking on progress more often would help. The Canva API reference in the canva-creator skill, part of Anthropic's small-business plugin, gives Canva's hard rate limit as 100 requests per minute per token.

It estimates about 5 API calls per design: 1 `POST /autofills`, 1 `POST /exports`, and about 3 polling rounds, the repeated status checks to `GET /autofills/{job_id}` and `GET /exports/{job_id}`. On that basis it names about 15-20 designs per minute as a safe ceiling under the cap.

Checking more often does not help. The reference sets a polling cadence of 3-5 seconds, because faster polling burns quota without speeding up completion.